**Changing style mid-session without reprocessing history**

You can give Claude a different output style partway through a Claude Code session and keep the prompt cache. The new instructions arrive as a conversation message, which leaves the system prompt and the prior turns readable from the cache. The change applies from the next message you send. There are three ways to make it: run `/output-style`, use `/config`, or change the `outputStyle` setting.